`ubuntu-24.04-firewall` is a GitHub-hosted runner that filters a job's outbound network traffic. In the anthropics/claude-agent-sdk-typescript repository, GitHub Actions jobs that call Claude select it with this line:

```yaml
runs-on: ubuntu-24.04-firewall
```

The repository's CLAUDE.md calls this protection the "egress-firewall runner" and lists it first among three protections. It tells coding agents, "Do not move a job that calls Claude to another runner."